A marketing assistant watched a colleague open a design tool right inside a Claude chat and wants the same thing. He does not know where to turn it on.

What he saw was an interactive connector, a work tool that shows up in the conversation through MCP Apps. Anthropic brought these to Claude on January 26, 2026. Getting started takes two steps: go to claude.ai/directory, then connect to apps under the "featured" section. The tools Anthropic named at launch were Amplitude, Asana, Box, Canva, Clay, Figma, Hex, monday.com and Slack. With Canva connected, for example, he can create a presentation outline and customize branding and design in real time inside Claude.